**Decision guide: which Claude admin control fits which concern**

During the week of December 7–11, 2026, Anthropic shipped three controls that let admins restrict Claude Code or Claude Desktop on third-party (3P). The term 3P describes the setup where Claude runs through a provider of the organization's choosing, like Amazon Bedrock.

**Concern: people adding commands that run outside the sandbox.** This control belongs to Claude Code. The sandbox restricts which files and websites Claude's commands can reach, and some commands are on a list that runs outside it. An admin can prevent people from adding to that list.

**Concern: Claude changing things in other apps without asking.** Organizations on Claude Desktop on 3P have a control for this. Connectors let Claude work in other apps, and choosing "Always allow" lets Claude act there without asking. An admin can stop people from selecting "Always allow" for actions that could change something. The control covers chats and Cowork.

**Concern: interactive pages stored on people's machines.** Live artifacts are interactive pages that Claude saves on people's computers. An organization using Claude Desktop on 3P that doesn't want them there can turn live artifacts off, which stops Claude from making them.

To choose among the three, start with the product. The sandbox control is for Claude Code, and the "Always allow" and live artifact controls are for organizations that use Claude Desktop on 3P.